Ben, a technical writer, has a plugin in Claude Code that he installed months ago for working with documents. Lately Claude never uses its tools, and he has reinstalled it twice, thinking the install was damaged.

Reinstalling won't help, because the plugin is the Documents plugin, which has been retired. Claude Code 2.1.359, released January 5, 2027, removed support for it. With that release Claude Code stopped running the plugin's `doc_*` tools, meaning the tools whose names begin with `doc_`.

Ben confirms his version with `claude --version` and sees 2.1.359, which explains the silence. Since Claude Code no longer runs those tools, the Documents plugin can be uninstalled, and he removes it. He also edits his own saved instructions, which told Claude to call a `doc_*` tool by name.